**When a scheduled trigger fails, can I tell which agent version it used and when it was meant to fire?**

Yes, the failed deployment run object in Claude Managed Agents (beta) records both. `agent` holds the agent's `id` and `version`, and `trigger_context` holds the trigger type and `scheduled_at`. You also get `type`, `id`, `deployment_id`, `created_at`, a null `session_id`, and an `error` with `type` and `message`. This run failed because its environment was archived:

```json
{
  "type": "deployment_run",
  "id": "drun_01abc124",
  "deployment_id": "depl_01xyz",
  "trigger_context": { "type": "schedule", "scheduled_at": "2026-05-09T00:00:00Z" },
  "session_id": null,
  "error": { "type": "environment_archived_error", "message": "environment `env_01abc` is archived" },
  "agent": { "type": "agent", "id": "agent_01ghi789", "version": 3 },
  "created_at": "2026-05-09T00:00:01Z"
}
```